Suppose a page previewed in a Code session of Claude Desktop on third-party (3P) needs a font or script from a host other than `localhost`, and the app blocks the request. The administrator fixes this by putting that host in the egress allowlist, `allowedEgressHosts`. The change reaches beyond the preview pane: the agent's shell commands can reach the newly listed host too.